**The `speed` field in a Managed Agents model config**

`speed` selects the inference speed mode in the `model` config object of a Claude Managed Agents agent, set through the beta Create Agent endpoint (`POST /v1/agents`). It takes `standard`, which is the default, or `fast`, which provides significantly faster output token generation at premium pricing. Not all models support `fast`, and invalid combinations are rejected at create time.

```json
{"model": {"id": "claude-opus-5-5", "speed": "standard"}}
```